The ip-clause-review skill in Anthropic's ip-legal plugin tells Claude to ask the user when the company's side on IP is ambiguous. Its examples are a collaboration agreement where both parties contribute and both receive rights, and a reseller agreement with flow-through IP. The scripted question is: "Which side is [company] on for this agreement's IP? Granting rights, receiving rights, or both? If both, I'll review each direction separately."